# How to Advance Cache Breakpoints Each Turn in a Claude Computer Use Loop

The Claude API allows four prompt cache breakpoints in total. A breakpoint only saves money when the content it marks appears again on later turns. These steps follow Anthropic's May 13, 2026 best practices for computer and browser use with Claude.

1. **Spend one breakpoint on the stable prefix.** Put it on the system prompt or the trailing tool definitions. This content rarely changes during a session and never needs more than one marker, so stacking all four there would waste three.
2. **Reserve the other three for recent tool results.** Anthropic notes that invalidation risk is highest in recent history and that savings there add up over a long session.
3. **Clear the old markers on every iteration.** Leaving last turn's markers in place would overrun the four-breakpoint limit.
4. **Move the markers forward** to the newest tool results.

Anthropic's example function performs steps 3 and 4:

```python
def set_trailing_cache_control(messages, max_breakpoints=3):
    """Place up to `max_breakpoints` ephemeral cache_control markers on the
    most recent tool_result blocks, after clearing any existing markers."""
    for msg in messages:
        for block in msg.get("content", []):
            if isinstance(block, dict):
                block.pop("cache_control", None)

    placed = 0
    for msg in reversed(messages):
        for block in reversed(msg.get("content", [])):
            if placed >= max_breakpoints:
                return
            if isinstance(block, dict) and block.get("type") == "tool_result":
                block["cache_control"] = {"type": "ephemeral"}
                placed += 1
```

The first loop strips `cache_control` from every content block in the messages. The second loop iterates backward through messages and through blocks within each message, tagging each `tool_result` block with `{"type": "ephemeral"}` until `max_breakpoints` markers are placed. With the default of 3, these markers plus the one on the stable prefix add up to the limit of four.